Having no commit in common with the base branch doesn't always block a Claude Code ultrareview. The outcome depends on the clone. If it has one or more branches and Claude Code can confirm that it is complete, `/code-review ultra` and `claude ultrareview` go ahead and cover every tracked file. If completeness can't be confirmed, or if the repository is one in which diffing every tracked file isn't possible for Claude Code, the review is refused, and the message begins `Could not find merge-base`.